`FDA-Clinical-Protocol-Template.md`, the protocol template in Anthropic's clinical-trial-protocol skill, covers the destruction of study records as well as their retention. It tells authors to indicate whether permission is required before records are destroyed and, if so, from whom. For a trial under an Investigational New Drug (IND) or Investigational Device Exemption (IDE) application, records should not be destroyed without the IND/IDE sponsor's agreement. The template adds that pharmaceutical companies who supply unapproved products should be consulted.